**Two cases of peer-led adoption: Salesforce and Slack**

"Turning conversation into knowledge: how Slack builds human-agent teams" is the second post in Anthropic's series on building human-agent teams; the first covered Anthropic's own lessons from building teams with multiplayer AI. In this conversation with Slack Chief Product Officer Jaime DeLanghe, the article holds that the quickest way to learn a new way of working is to watch a teammate do it. It offers two cases.

| | Salesforce | Slack |
|---|---|---|
| Vehicle | How I Slackbot, a company-wide channel that is public by default | A canvas written by one product manager (PM) |
| Participants | Thousands of members, by DeLanghe's count | PMs and their teams |
| Content | Skills, debugging tips and workflow tricks | What the PM did to set up with Claude, and how |
| Spread | A trick from a sales process can end up reshaping an engineering process | Other PMs copied the format; teams organized workshops and built their own git repos |
| Lesson drawn | Stand up a company-wide show-and-tell channel | Encourage write-ups that others can copy |

The Slack case began when that PM got the developer experience lead to help him get set up. DeLanghe says the push to get PMs using Claude "was the most self-organized thing you could possibly imagine." A short "what I did and how" doc, the article notes, turns one person's setup into a team template or skill.

Both cases involve showing work to colleagues. On that subject the article says that, once genuinely sensitive material is walled off, discomfort with being seen mid-process is the main reason work moves into direct messages, more than secrecy. It wants psychological safety to drive the public-private line, so that rough drafts and half-formed questions can be shared. DeLanghe says that "you gain trust by giving trust."